**Q: Years of habit have me flattening union types and pruning optional parameters so that strict mode accepts my tools. Still necessary on Claude Sonnet 5.6?**

Not for the sake of those limits. The caps on optional parameters and on union-type parameters, which bind Claude 5.5 and earlier models, don't apply to Claude Sonnet 5.6. The ceiling on strict tools, meaning tools marked `strict: true`, rises as well: one request may carry 256 of them, where Claude 5.5 and earlier models allow 20.

Only the complexity limits were relaxed. The remaining JSON Schema limitations for structured outputs and strict tool use are still in force on Claude Sonnet 5.6, and most keywords that aren't part of JSON Schema produce a 400 error.